A student building a weekend recipe app on Claude through Vertex AI defined one tiny tool, marked it for reuse, and sent a test request. Nothing appears to have been stored, even though the marker is spelled correctly:

```python
last_tool["cache_control"] = {"type": "ephemeral"}
```

The cause is size. In prompt caching, a marker like this Python line sets a cache breakpoint, and a breakpoint whose content up to that point is under the minimum length doesn't write anything to the cache.

What counts is everything up to the breakpoint, in the order of tool schemas, system prompt, then message history. Tools come first, so a breakpoint on the last tool writes only when the tools alone reach the minimum. The student can watch `cache_creation_input_tokens` in the usage field to see how many tokens a request wrote.